A Windows user who wants the operating system to limit the shell commands Claude runs needs to start Claude Code in WSL2, because WSL2, macOS, and Linux are the platforms where that protection runs. A team that wants the same limits for everyone can have its organization make them mandatory instead of leaving the choice to each person. In both situations the Claude Code feature in question is Bash sandboxing.